**Worked example: phasing in network access for a new Claude Enterprise organization**

An owner sets up a new Claude Enterprise plan organization and opens Organization settings > Capabilities. Code execution and file creation, the feature that lets Claude run code in a sandboxed container to build files, is already enabled by default. Allow network egress, which controls outbound network access, is toggled off by default. On this page the owner can disable the feature with the Code execution and file creation toggle, enable network access, or configure network controls, including domain whitelisting.

Team and Enterprise owners have four access levels to choose from: egress toggled off, package managers only, package managers and specific domains, or All domains. Claude is most powerful with network access enabled, since it can then install new packages, pull in real-time data and interact with web services. This owner is cautious and follows the phased approach that Anthropic recommends for such organizations.

**Phase 1: network access off.** The owner leaves the default in place, the most secure configuration. Claude executes code and creates files, and code in the sandbox can't communicate externally. Connectors and artifacts still can.

**Phase 2: package managers.** As the team builds confidence, the owner switches to package managers only. This unlocks pip, npm and other package managers for installing dependencies, which significantly expands what Claude can build.

**Phase 3: specific domains.** When a business requirement calls for a particular online resource, the owner selects package managers and specific domains and adds that domain individually to the allowlist, keeping visibility into what is permitted.